**`disableWslSessions` and WSL sessions under `allowedWorkspaceFolders`**

`disableWslSessions` must be set to `false` in machine policy (`HKLM`) for a Claude Desktop Code session to run in WSL under `allowedWorkspaceFolders`, whenever that folder list was sent by a bootstrap server or the Enterprise Admin Console. Version matters as well. Before Claude Desktop 19.28495.1, every WSL session is refused for as long as `allowedWorkspaceFolders`, the setting that produces the filesystem sandbox, is set.